`hiring_decision.md`, the sample report in the chief of staff agent folder of the anthropics/claude-cookbooks repository, begins with an executive summary. That summary states a recommendation and then gives a table comparing current and post-hiring values for monthly gross burn, monthly net burn, cash runway and break-even timeline at the fictional TechStart Inc. Numbered parts follow: "1. Total Cost Analysis", "2. Burn Rate Impact", "3. Runway Analysis", "4. ROI Analysis" and "5. Alternative Options Analysis".